**Walkthrough: two turns of a cached product-manual assistant in Go**

An assistant answers questions about a long product manual using Claude Opus 5.6 on the Claude API. The Go program caches the manual and sends cache diagnostics, a `Diagnostics` field that belongs on every turn.

The system prompt comes first. `System` expects a `[]anthropic.TextBlockParam`, so the instructions and the manual can be separate blocks. Only the last block gets `CacheControl`, and that one marker caches the system prompt together with any tools in the request.

```go
system := []anthropic.TextBlockParam{
    {Text: instructions},
    {Text: manual, CacheControl: anthropic.NewCacheControlEphemeralParam()},
}
```

`NewCacheControlEphemeralParam()` gives the cache entry the default TTL (time to live) of 5 minutes.

Turn one has no earlier response to name, so it sends an explicit null. Leaving the struct empty as `anthropic.DiagnosticsParam{}` would send nothing. `param` is the package `github.com/anthropics/anthropic-sdk-go/v2/packages/param`.

```go
params := anthropic.MessageNewParams{
    Model:       "claude-opus-5-6",
    MaxTokens:   16000,
    System:      system,
    Messages:    firstTurn, // []anthropic.MessageParam
    Diagnostics: anthropic.DiagnosticsParam{PreviousMessageID: param.Null[string]()},
}
previous, err := client.Messages.New(context.Background(), params)
if err != nil {
    log.Fatal(err)
}
```

Turn two reuses the same `System` value, carries the longer history, and swaps the null for the ID of the response just received:

```go
params.Messages = secondTurn // history plus the new question
params.Diagnostics = anthropic.DiagnosticsParam{PreviousMessageID: anthropic.String(previous.ID)}
resp, err := client.Messages.New(context.Background(), params)
```

A third turn would pass `resp.ID` in the same way.